**Q:** I figured the ask should go right at the top of everything, whether it's a landing page, an email or a blog post. Does Anthropic's marketing plugin say the same?

**A:** Only for landing pages. The `content-creation` skill in the marketing plugin of Anthropic's knowledge-work-plugins repository varies the placement of a call to action (CTA) by format. On a landing page the CTA goes above the fold, so users do not have to scroll to act. In an email it comes after value has been established, and not in the first sentence. In a blog post it goes at the end, once you have earned the reader's trust.